Out in the marsh, birdwatchers describe a sighting to a field-journal app and wait for its Claude API assistant to suggest a species. The solo developer has a folder of forum bookmarks about slow replies and wants one published reference to read before touching any code.

Claude Platform has a cookbook on this subject, titled "Latency optimization on the Claude API". It is published at https://platform.claude.com/cookbook/latency-optimization-latency-optimization.

Reading it does not replace testing on the journal app itself. A latency change counts as a win only after the project's eval, its quality test, shows that quality held and a measurement shows that the wait fell on that workload. The developer should time the current setup beside any change in the same run, on the same tasks and from the same client, because latency varies with traffic load and time of day.